**Pre-merge checklist: will this refactor invalidate Claude's earlier thinking?**

Use this list before shipping a change to code that builds Claude API requests for a model with preserved thinking, such as Claude Opus 5.6, Claude Sonnet 5.6 or Claude Haiku 5.5. When a request sends thinking blocks back to one of these models, the API runs a prefix check. It compares what now precedes each block (`system`, `tools` and earlier messages) with what the block's `signature` recorded when Claude produced it.

**Safe to merge**

- [ ] *The diff only touches request parameters.* A new `max_tokens`, a lower `effort`, a different `tool_choice`, fresh `metadata`, another `thinking.display` value or a changed `model` is not counted. The comparison covers `system`, `tools` and messages, and nothing else.
- [ ] *The diff swaps the JSON serializer.* Sorted keys, minified output or extra whitespace make no difference, since the API compares parsed JSON and not the text that carried it.
- [ ] *The diff adds, moves or removes `cache_control` markers.* These tell the API where to cache. Claude doesn't read them as content, so the check skips them.
- [ ] *The diff involves a tool marked `defer_loading: true` that nothing has referred to.* Such a tool stays outside Claude's context until something refers to it, so it isn't counted before then.

**Stop and redesign**

- [ ] One word of a tool description changes mid-conversation.
- [ ] The system prompt is rebuilt with a new date.
- [ ] An earlier message of any role is edited, inserted, moved or deleted.
- [ ] A thinking block between two others is left out.

For updates like these, keep the earlier content as it was and add a new message at the end of the conversation.